**Setting up typescript-lsp for Claude Code with npm. My understanding is that the language server gets installed globally, and that the `typescript` package goes in alongside it. Correct?**

Yes on both counts. The README of the typescript-lsp plugin, Anthropic's TypeScript/JavaScript language server plugin for Claude Code in the `claude-plugins-official` repository, says to install the TypeScript language server globally via npm with this command:

```bash
npm install -g typescript-language-server typescript
```

The `-g` flag makes the install global. Two packages are named in the command, `typescript-language-server` and `typescript`, so one run installs both of them.